**New here. Do background commands and scheduled tasks count as running multiple agents in Claude Code? Both seem to go without me.**

Both run without you driving each step, but neither one splits work across agents. A background bash command executes a single shell command while the conversation stays unblocked, and no agent gets spawned for it. A cloud scheduled task does start a session, but on a schedule in the cloud, which is different from running in parallel on your machine. To divide work among several Claude workers, look at Claude Code's five parallel approaches: subagents, agent view, agent teams, dynamic workflows, and projects.